**Timing requests is only measurement, so it isn't billed, right?**

*I'm new to the Claude API. I want to rerun our support bot's test conversations with a stopwatch on them, and I figured a test doesn't count as real usage.*

It counts. A timed run sends real requests to the Claude API and spends real API money, and a baseline run of your current setup is billed too. You can price the run before starting it: take token counts from your application's logs (the per-call `usage` objects) or from the code that builds the requests, then apply current Claude API pricing. A figure labeled "estimated" is acceptable as a first answer. Look prices up fresh before stating a dollar amount. Reading logs you already have, or reading the code, costs nothing.